Ravi administers developer machines at a logistics company. He has decided that links in web pages should not be able to open Claude Code terminal sessions, and he wants that choice to hold for every employee.

Claude Code normally registers a handler for deep links, the `claude-cli://` URLs that open a terminal session. To prevent registration entirely, set `disableDeepLinkRegistration` to `"disable"` in `settings.json`:

```json
{
  "disableDeepLinkRegistration": "disable"
}
```

That suits an individual developer. To enforce it across the organization so that users cannot re-enable it, Ravi sets the same value in managed settings instead.

The setting covers `claude-cli://` links only. It does not cover the VS Code extension's `vscode://anthropic.claude-code/open` handler or the `claude://` links that Claude Desktop handles.